A code reviewer wants to see Claude's completed change in the context of the entire file, not as a fragment, and she has been opening the file separately to scroll around the edit. She also noticed that chats she picked from her list of sessions had stopped showing edits in their own tab.

Both points concern the Claude Code extension for VS Code, and Claude Code 2.1.336 (December 3, 2026) improved both. In the extension's new look, Open diff shows a finished edit in the diff editor together with the whole file. For chats opened from the session list, edits went back to opening in a diff tab, on the condition that there is room beside the chat. Without that space, she should not expect the diff tab.